A non-empty project name, at least one assigned team member and a start date that is not in the past are concrete conditions that can each be checked. Anthropic's guide to building skills for Claude lists them beneath the line "CRITICAL: Before calling create_project, verify:" and marks that version as good. It marks "Make sure to validate things properly" as bad. The pair illustrates a cause of unfollowed skill instructions that the guide calls ambiguous language.